Requests like "update my profile", "edit my config", "tune my playbook", "change my [thing]" or simply "customize" all point to the same skill in the AI Governance plugin of Anthropic's claude-for-legal repository. The user can name the section of the practice profile to adjust, or describe the desired change, and pass that as the argument. The skill that handles these requests is `/ai-governance-legal:customize`.